**Setting MCP server policy for Claude Code from the claude.ai console**

An Owner on a Team or Enterprise plan who wants to govern MCP servers through Claude Code server-managed settings delivers two policy keys, `allowedMcpServers` and `deniedMcpServers`. This route carries those keys but can't ship the managed MCP file to machines. If that file has been deployed at its system path, turning on server-managed settings doesn't switch it off, because Claude Code loads it apart from the managed settings tier. The file in question is `managed-mcp.json`.